**After interrupting a Claude Managed Agents session, how do I know it has really finished? I'm using TypeScript.**

Drain the event stream until one of two things arrives: a `session.status_terminated` event, or a `session.status_idle` event whose `stop_reason.type` is not `requires_action`.

```ts
const stream = await client.beta.sessions.events.stream(session.id)

await client.beta.sessions.events.send(session.id, {
  events: [{ type: 'user.interrupt' }],
})

for await (const event of stream) {
  if (event.type === 'session.status_terminated') break
  if (
    event.type === 'session.status_idle' &&
    event.stop_reason.type !== 'requires_action'
  ) break
}
```

The extra check on idle events matters because `requires_action` means the agent is waiting for something from your client, such as a tool confirmation, so the session is not done. Once the loop exits, you can verify the resulting state with `sessions.retrieve()`.